**Getting devices to pull Claude Desktop configuration from your own endpoint**

For Claude Desktop to receive settings from an organization's own service, several pieces must be in place. The administrator first picks the mode the app uses to authenticate. An HTTPS endpoint then has to verify and authorize every caller and reply with that caller's configuration in JSON. Each device needs keys such as `bootstrapUrl` that point the app at the endpoint. A launch on a test device, with a sign-in if prompted, checks that the settings apply. Together these steps deploy a bootstrap server.